The MCP Tasks and Events Working Group, part of the Model Context Protocol community, has four Leads, each on an initial term. They are Clare Liguori of Amazon Web Services (GitHub @clareliguori), Peter Alexander (@poita), Luca Chang of Amazon Web Services (@LucaButBoring), and Caitie McCaffrey of Microsoft (@CaitieM20). The charter lists no organization for Peter Alexander.